# Troubleshooting: A List Result Does Not Match Its Page Type (Anthropic Go SDK)

**Symptom.** A Go program using `anthropic-sdk-go` fails to build when the result of a `List` call is assigned to a variable or passed to a helper.

```go
var keys *pagination.PageCursor[anthropic.APIKey]
keys, err = client.Organization.APIKeys.List(ctx, query) // type mismatch
```

**Cause.** The SDK's List methods do not all return the same generic page type. Some return `pagination.Page` and others return `pagination.PageCursor`. Listing API keys (GET /v1/organizations/api_keys) gives a `*pagination.Page[anthropic.APIKey]`, so a variable or helper typed for `PageCursor` cannot hold it.

**Fix.** Declare the type that the method returns.

```go
var keys *pagination.Page[anthropic.APIKey]
keys, err = client.Organization.APIKeys.List(ctx, query)
```

The reverse mistake happens when code written for API keys is copied to another resource. These four methods return `PageCursor`:

| Method | Request | Element type |
|---|---|---|
| `client.Skills.Versions.List` | GET /v1/skills/{skill_id}/versions | `anthropic.SkillVersion` |
| `client.UserProfiles.List` | GET /v1/user_profiles | `anthropic.UserProfile` |
| `client.Organization.ExternalKeys.List` | GET /v1/organizations/external_keys | `anthropic.ExternalKey` |
| `client.Organization.Federation.Issuers.List` | GET /v1/organizations/federation_issuers | `anthropic.FederationIssuer` |

**If the build still fails,** compare the arguments with the signature. Each method has its own params type, namely `anthropic.SkillVersionListParams`, `anthropic.UserProfileListParams`, `anthropic.OrganizationExternalKeyListParams` and `anthropic.OrganizationFederationIssuerListParams`, while API keys use `anthropic.OrganizationAPIKeyListParams`. Among these five methods, the skill-version one alone needs an extra string, because it lists the versions of one skill: `client.Skills.Versions.List(ctx, skillID, params)`. The remaining four take the context followed directly by their params.